After polling shows that a Claude Message Batches API batch has ended, the next job is visiting each request's result in turn. Java's try-with-resources holds the response, `stream()` exposes the individual results, and a `forEach` lambda handles each one as a `MessageBatchIndividualResponse`. The resource being opened is a `StreamResponse`, and the Anthropic Java SDK method that produces it is `resultsStreaming(batch.id())` under `client.messages().batches()`.

```java
try (StreamResponse<MessageBatchIndividualResponse> results =
        client.messages().batches().resultsStreaming(batch.id())) {
    results.stream().forEach(response -> {
        response.result().succeeded().ifPresent(ok ->
            System.out.println(response.customId() + ": done"));
    });
}
```